A video-game testing agent on Claude Opus 5.6 plays through long builds, and its history keeps growing. The team hesitates to let the API shrink the context, having seen 400 errors after trimming turns themselves.

Those errors came from the prefix check, which invalidates a thinking block when content before it changes. The check compares what you sent, not what Claude read. Compaction at a token threshold and context editing alter only what Claude reads, so they never count as changes.

After a threshold compaction block, the API compares just the messages from that block onward, plus `system` and `tools`. With async tools, it also compares each tool call still running at that block and that call's last result before the block, so those must stay unchanged. On-demand compaction is different: it has its own conditions for kept thinking to stay valid.